**Status-code tests won't catch this migration change**

A test suite that only watches for failed Messages API calls can pass while users of a Claude Opus 5.6 agent see less than they used to, since no error marks the loss. Interfaces built for Claude Sonnet 5 or for Claude Opus 5, 4.8, 4.7, 4.6, 4.5 or 4.1 got every piece of between-tool text as `text` blocks, and those on Claude Sonnet 5.5 with `between_tools` got a summary per update. What goes missing is the progress update, the longer text between tool calls that Claude Opus 5.6 hides by default.